**Threshold compaction in the Claude API**

A long conversation with Claude runs into two problems. It eventually approaches the context window limit, and well before that point, response quality degrades as the history grows. Compaction addresses both by replacing older content with a concise summary. The effective context length of a conversation or task gets longer, while the context Claude actively works with stays small.

Claude Platform supports two kinds of compaction side by side. Threshold compaction, a beta feature, is the automatic kind: the developer attaches a token threshold to ordinary requests, and when input reaches it, the API writes the summary partway through the request. On-demand compaction leaves the timing to the developer, who decides when the summary is written.

Inside a request that crosses the threshold, the server performs four steps:

1. It detects that input tokens have reached the trigger threshold.
2. It generates a summary of the current conversation.
3. It places that summary in a `compaction` block.
4. It continues the response using the compacted context.

One step belongs to the client. The application appends the response, `compaction` block included, to its list of messages and sends that list on the next request. The API then drops every content block that comes before the `compaction` block, so the conversation carries on from the summary. The application has no need to remove those earlier blocks itself for the API to ignore them.